Players on a chess-training site can ask a coach bot for a deep engine analysis of a whole tournament. The Rust backend needs minutes for it. The developer wants the bot to answer other questions meanwhile, and she doesn't want a brief API overload to kill the loop and strand the analysis.

Async tools on the Claude Messages API cover the first wish: the backend replies with a running `tool_result` and delivers the analysis later. Setup in the Rust SDK has two parts:

```rust
// client with 10 retries
anthropic::ClientBuilder::from_env().max_retries(10).build()?

// wait tool, added to the request
.add_tool(WaitTool20261101::new().max_wait_seconds(600))
```

Ten retries help the loop survive a short overload while a call is running. The wait tool lets Claude pause until a result arrives, and 600 seconds is the longest single wait. The API tells Claude that limit but measures no timeout, so the Rust code has to apply it.